# Worked Example: Frame Sizes and Sleep Times for Zoom Raw Data

Two calculations sit behind the virtual camera and virtual microphone code in the send-raw-data example for the Zoom Windows Meeting SDK, part of the Zoom plugin in anthropics/knowledge-work-plugins.

**How many bytes is one 1920x1080 video frame?**

The virtual camera takes frames in YUV420, also called I420. The Y (luminance) plane comes first at full size. The U (Cb) and V (Cr) planes follow, each at half the width and half the height.

- Y plane: 1920 x 1080 = 2,073,600 bytes
- U plane: 960 x 540 = 518,400 bytes
- V plane: 960 x 540 = 518,400 bytes
- Total: 3,110,400 bytes, which equals width × height × 1.5

The example obtains this length from the converted OpenCV matrix. A frame read by `cv::VideoCapture` is converted from BGR, measured, and sent:

```cpp
cv::cvtColor(frame, yuv, cv::COLOR_BGR2YUV_I420);
char* buffer = (char*)yuv.data;
int frameLen = yuv.total() * yuv.elemSize();
SDKError err = video_sender_->sendVideoFrame(buffer, width, height, frameLen, 0);
```

The result `err` is tested against SDKERR_SUCCESS. A 33 ms sleep after each frame sets the rate at 30 fps, and a failed read resets `cv::CAP_PROP_POS_FRAMES` to 0 so that playback starts over.

**How long does one audio chunk last?**

The virtual microphone code sends 640-byte chunks at a sample rate of 48000 Hz. Each 16-bit sample takes 2 bytes, so a chunk holds 640 / 2 = 320 samples, and 320 / 48000 seconds is about 6.67 ms. The loop therefore pauses for this long between chunks:

```cpp
std::this_thread::sleep_for(std::chrono::microseconds(6667));
```